Changing connector versions halfway through a chat is not an option once a remote tool has contributed a picture. Say a Model Context Protocol (MCP) tool returned a floor plan and the user now asks about one room. The next Messages API request sends the earlier assistant message exactly as received, and the floor plan in it counts toward the request's image limits. Any different `mcp-client` header gets a 400 error, so the MCP connector (beta) header stays `mcp-client-2026-11-21`.